Claude Opus 5.6 and Claude Sonnet 5.6 are both outside the set of models that the `output-300k-2026-03-24` beta covers. That beta applies to Message Batches, the Claude API feature that processes Messages API requests asynchronously, and it lifts the cap on `max_tokens` (the output token limit of a request) to 300,000 on supported models. A Java batch whose requests use `.model("claude-opus-5-6")` therefore cannot count on the higher cap, and the same is true of a batch aimed at Claude Sonnet 5.6.